**Showing elapsed time without breaking the cache**

The elapsed-time clock is a note that tells the model how long a task has been running, shown against any time limit that applies. On the Claude API it should be appended after the newest user message. Never add it by rewriting earlier content. Prompt caching reuses the unchanged opening part of the prompt, called the prefix, and appending the clock keeps that cached prefix matching.